Six months in, a chief of staff notices that colleagues use Claude only when they happen to remember it. The weekly pipeline review and monthly board deck are still put together by hand.

The Habit phase of a Claude rollout addresses this: lasting adoption means Claude is already running when users sit down in the morning. Two moves apply.

First, get everyone one scheduled task, a saved prompt that Claude runs automatically on a schedule. Once a daily pipeline digest or weekly report lands automatically, Claude comes to the user. The rollout owner should run one personally, and check its first result, before asking champions (the power users who build for their teams) to teach it.

Second, embed Claude in existing rituals. The Claude-generated digest becomes the standard for the weekly pipeline review, and a Claude-assembled first draft becomes the standard for the monthly board deck.